One cold cache miss per cleanup is the target when a Claude API client shortens old tool results itself. Reaching it means rewriting history only when a work phase finishes and leaving the existing message array byte-identical until the next such point; altering it turn by turn produces a fresh miss each time. This technique is client-side pruning at natural boundaries, and it works this way on Claude models that do not run the preserved-thinking check, which treats client-side trims as history edits.